**Q: Is there any official training for Claude Tag? And do I get anything for finishing it?**

Yes. Claude Academy has a course named "Introduction to Claude Tag". Its lessons run from getting started with Claude Tag, through shaping how Claude works in your channels and running one task well, to expanding what Claude owns. After the last lesson, "Review your team's habits", you reach the "Check your understanding" part. That part holds the course's only quiz, labelled "Quiz 1 of 1" and listed at 15 minutes. The completion badge comes next, as the final item of the course. You'll find it on Claude Academy under Courses, and you should set aside about a quarter of an hour for the quiz itself.